**Q: Can my service get notified when external storage fails or comes back, rather than finding out later?**

Yes, through webhooks. Version 1.13.0 of the Anthropic TypeScript SDK, released on 2026-11-23, added webhook events for external storage failure and for external storage recovery, so your handler can react to both.

The same release added External Storage to the Admin API beta. It arrived as a beta feature, so look for it in the beta part of the Admin API when you work with 1.13.0.